Eight rounds at most leave little room for edits whose effect would vanish in an eval's noise. An example plan for improving a Claude-powered app therefore passes over single-line rewordings and picks larger moves, such as adding a rule or rewriting a section. Each move is a single proposal from a fresh analyzer that has read transcripts of the train cases, followed by applying it, rerunning the whole eval set and posting a status table. The size threshold these changes must clear is called the noise floor.